# Which Claude Code session label can you resume with?

A Claude Code session (a saved conversation) that you never name still receives labels. Of the two that Claude Code assigns, only the generated title can be passed to `claude --resume` or `/resume`.

| Label | Example or form | Resume handle? |
| :- | :- | :- |
| Name you set | `auth-refactor` | Yes |
| Generated title | Short summary of your first prompt | Yes |
| Plan-based title | Generated from an accepted plan | Yes |
| Default display name | `my-app-3f` | No |

**If the label is a directory name with a two-character suffix,** it is the default display name, which an interactive session gets at start. It shows in listings of running sessions, such as `claude agents --json` output, until your own name or a generated title replaces it. Before v2.1.341 it remains until you name the session or accept a plan.

**If an untitled session is listed as something like `mac-quiet-otter`,** you are on v2.1.349 or later with Remote Control on, and the listing uses the name shown by claude.ai and the Claude app.

**If the label summarizes your first prompt,** it is the generated title. A background request to the small/fast model, normally a Haiku-class model, writes it. A `claude -p` run started directly from a shell or script receives none, and neither do terminal and Agent SDK sessions when `CLAUDE_CODE_DISABLE_TERMINAL_TITLE` is `1`.

**If you accepted a plan in plan mode** without naming the session first, a plan-based title has replaced the earlier one. Both titles resolve like a name you set.

In the session picker, each row shows the first available of your name, the AI-generated title, a conversation summary, or one of your prompts. Sessions made with `/branch` or `--fork-session` have their own IDs and their own rows.